Priya maintains an internal chat tool for her engineering team. The team's server holds several carefully written instruction templates, but her tool has no way to show people which templates exist, and it cannot fill in details such as which document a template should act on. Her colleagues end up pasting the text in by hand.

Since the server speaks MCP (Model Context Protocol), what Priya needs is prompt functionality in her MCP client. It does two jobs: it lists all the prompts available on the MCP server, and it retrieves a specific prompt with variables interpolated into it. In a Python client, these jobs map to two methods. `list_prompts` returns the server's prompts, and `get_prompt` takes a prompt name and arguments and returns the finished messages.